# Migration note: pointing an existing `ant` script at Amazon Bedrock

A nightly script uses the `ant` CLI with `ANTHROPIC_API_KEY` exported, and the team now wants it to call Claude Opus 5.6 through Amazon Bedrock. Four things change.

**The region is added.** The latest version of `ant` targets Bedrock's `bedrock-runtime` endpoint once `ANTHROPIC_BEDROCK_REGION` is set or `--bedrock-region` is passed. Signing uses the default AWS credential chain, except when `AWS_BEARER_TOKEN_BEDROCK` is set.

**The old credentials are removed.** A leftover `ANTHROPIC_API_KEY` wins over the region and can route the request somewhere other than Bedrock. The same goes for `ANTHROPIC_AUTH_TOKEN`, a profile chosen with `--profile` or `ANTHROPIC_PROFILE`, Workload Identity Federation variables and settings for other cloud platforms. All of them must be unset. This command confirms the result when it runs with the region setting that the script uses:

```bash
ANTHROPIC_BEDROCK_REGION=us-west-2 ant auth status
```

The `Bedrock` row has to be marked `(active)`.

**The account is checked.** Claude Opus 5.6 is a Covered Model, meaning that a data retention requirement has to be met before the first call. If retention is off and the account isn't confirmed for zero data retention, Bedrock rejects requests to this model.

**The model argument becomes an inference profile ID**, which is a routing prefix plus the base model ID:

```bash
ANTHROPIC_BEDROCK_REGION=us-west-2 ant messages create \
  --model global.anthropic.claude-opus-5-6 \
  --max-tokens 1024 \
  --message '{role: user, content: "Hello, world"}'
```

One exception applies if the script also calls a model numbered 4.6 or lower. Those models don't support API version `2026-10-21`, the CLI's default, on Bedrock. For them, supply a request body on stdin with `anthropic_version` set to `bedrock-2023-05-31`.